Can an alert in a security information and event management (SIEM) system dependably catch the moment when the Security posture page is switched off or back on? It cannot when its input is the Activity Feed of Anthropic's Compliance API, since not every such switch is recorded there. A security team should avoid depending on a detection rule over the Activity Feed for this purpose.